Seeing what a Claude Tag Bundle lets Claude use in Slack takes separate calls to the Claude API's beta organization endpoints. For domains, the call is List Bundle Domains. Repositories come from Get Bundle Repositories, and Plugins from Get Bundle Plugins. Credentials are available, with no secret included, from List Bundle Credentials. These calls are needed because Get Bundle, the endpoint that retrieves the Bundle itself, omits what the Bundle grants.